The developer portal at claude.ai/directory/manage is where a developer submits a plugin for listing in Anthropic's directory. The submission points to a GitHub repository that holds the plugin. Anthropic checks each version before that version can go live. After the plugin is listed, people can add it from claude.ai and use it in chat, Cowork, and Claude Code.